Oleg has just written click handling for a remote Windows machine. To test it, he keeps prompting Claude and hoping that it picks a click at a useful spot, which makes each check slow and unrepeatable.

A driver for the beta computer toolset (`computer_toolset_20260801`) in the Anthropic TypeScript SDK can be exercised with no API call at all. Its `toolResult()` method accepts a hand-built `BetaToolUseBlock`, the block type that represents a tool call from the model. With `desktop` as an instance of his `BetaAbstractComputerToolset20260801` subclass, he writes:

```ts
await desktop.toolResult({
  type: 'tool_use',
  id: 'toolu_1',
  toolset_name: 'computer',
  name: 'left_click',
  input: { coordinate: [640, 360] },
});
```

The coordinate is in screenshot pixels, so this call also checks his scaling to display pixels. A refusal or failure comes back as an `is_error` result that he can inspect.